**A backend service on a subnet with restricted egress**

Consider a backend service that calls the Claude API directly from a subnet where outgoing connections are denied unless a rule permits them. For IPv4, its rules must permit `160.79.104.0/23` as well as `153.61.224.0/22`. Those destinations also serve Claude Console and claude.ai, Team and Enterprise plans among them. Anthropic calls these its inbound IP addresses, since the traffic comes in to Anthropic. If the service used Claude Platform on AWS or Claude Models on Google Cloud (Anthropic managed) instead, its API requests wouldn't travel to these ranges.